**`x-mcp-header-encoding`: a rejected annotation**

Implicit encoding was one of four approaches weighed in SEP-2243, the Model Context Protocol (MCP) proposal for Streamable HTTP headers created 2026-02-04. It would have let a parser infer a header value's encoding from an annotation in the tool definition, for example:

```
"x-mcp-header-encoding": "base64"
```

The wire format would have been the simplest, with no sentinels or extra headers, but the SEP rejected it. Intermediaries would need the tool schema to know whether to decode a value, which defeats the purpose of exposing values in headers. A static per-parameter decision also handles the mixed case poorly.